**Who can remove a custom role's mobile app restriction**

A custom role's restriction on Claude Mobile apps, available on Enterprise plans, can be removed by anyone who can manage roles. That includes a restriction that applies to the person removing it. Each such change is recorded in two places, the organization's audit logs and the Compliance API.